**Q: I grouped skill usage by RBAC group, added up the rows, and got more than the organization total. Shouldn't they match?**

Not necessarily. With `group_by[]=rbac_group_id` on `GET /v1/organizations/analytics/skills`, the Claude API's beta Get Skill Usage endpoint (Claude Enterprise plan, `read:analytics` scope), a user is attributed to every group they held at any point during each covered UTC day. Someone who belonged to two groups on a day, or moved from one to another that day, is attributed to both.

The grouped rows are therefore not an exclusive partition, and they can sum above org-level totals. For an organization-wide figure, send the request without `group_by[]` instead of adding group rows.